**Plugin marketplace validation keeps hitting my HTTP client's timeout. How long should I wait?**

A validation in the Claude Enterprise Plugins API, through either `validate_repository` or `validate_archive`, can run for up to 120 seconds. Set your client's timeout well above 120 seconds so that the response has room to arrive.

When the validation itself does not finish within those 120 seconds, you learn about it from the report, which carries this field:

```json
{ "manifest_error_code": "marketplace_validate_deadline_exceeded" }
```

A client that gives up early never sees that code. `manifest_error_code` is the report field that is set when nothing could be validated.